A finance lead at a logistics company is closing the books for the quarter. One total for the organization's Claude spending won't do, because she wants to see the dollars over a stretch of dates and split into categories she can compare.

The Claude API has a beta organization analytics endpoint for this, called "Get Cost By Dimension". It returns cost in USD across a date range, broken out by dimension. A dimension is an attribute that the cost gets divided along, so the result arrives as a breakdown and not as a single sum.

She asks an engineer to call it with a GET request:

```
GET /v1/organizations/analytics/cost
```

The engineer notes that the endpoint sits among the Claude API's beta organization analytics endpoints, and that the figures it reports are in US dollars.